Kwame, a technical writer, shared a Claude Code slash command that copies a finished text file so it can be pasted elsewhere. It works on his Mac, but a reader on Linux reports that the copy step fails.

The cause is a line like !`pbcopy < file.txt`. The marketplace-considerations reference of the command-development skill (plugin-dev plugin, anthropics/claude-plugins-official) labels that exact line as bad because it is macOS-specific, and advises avoiding platform-specific commands in distributed slash commands. Its good pattern uses `command -v` to test which clipboard tool exists and takes the first one found:

```
if command -v pbcopy > /dev/null; then
  pbcopy < file.txt
elif command -v xclip > /dev/null; then
  xclip -selection clipboard < file.txt
elif command -v clip.exe > /dev/null; then
  cat file.txt | clip.exe
else
  echo "Clipboard not available on this platform"
fi
```

The order is `pbcopy`, then `xclip`, then `clip.exe`. With none of them present, the user sees a message saying the clipboard is unavailable.